The `supplier-escape-to-alternate-source` skill in Claude for Manufacturing defines what happens when two systems are unavailable. Without the ERP (NetSuite or Infor M3), the demand picture and vendor list for the alternate-source package come from documents or are asked for, and the package says which. Without the quality document library, the recurrence check reports "no searchable history available" rather than staying silent.